**Decision guide: which template will the Protocol Foundation step use?**

The clinical-trial-protocol skill for Claude Code, published in Anthropic's anthropics/healthcare repository, drafts Sections 1-6 of a clinical study protocol in its Step 2 subskill, "Clinical Protocol Foundation". The listed prerequisites are `waypoints/intervention_metadata.json`, `waypoints/01_clinical_research_summary.json` and at least one `.md` protocol template in `assets/`. The template is chosen through these questions.

**Did the user supply a template in Step 0?** Claude is told to check the `user_provided_template` field in `waypoints/intervention_metadata.json`. When `user_provided_template.provided` is `true`, it verifies that the file at `user_provided_template.file_path` exists and can be read. A valid file becomes the template and is recorded with `"template_source": "user_provided"`. This route has first priority.

**If not, how many `.md` files are in `assets/`?**

- With exactly one, Claude uses it automatically.
- With several, Claude presents a numbered list and asks the user to select one.
- With none, and no user-provided template either, the subskill displays an error and exits.

A template taken from `assets/` is recorded with `"template_source": "directory"`.

**What happens once a template is chosen?** The instructions have Claude read it in its entirety. From the template and the shared guidance it is to internalize the NIH structure for Sections 1-6, the content depth targets, the terminology appropriate to a device or a drug, the table formatting guidelines, and the quality principles "comprehensive over brief, specific over generic."